**Skill limit per session**

The skill limit in Claude Managed Agents (beta) is 500 skills per session. Skills are reusable, filesystem-based resources that give an agent domain expertise. The count is taken once across all of the session's agents, so the maximum applies to the session as a whole and is not a separate allowance for each agent.